Sometimes a Rust program holds a value only part of the time, stored as an `Option`, and wants the matching nullable field omitted from the Claude API request whenever the value is absent. Anthropic's Rust SDK (beta) covers this case. Bring `anthropic::OptionExt` into scope, then hand the field's setter the `Option` with `.or_unset()` called on it. A `None` then results in the field not being sent at all, rather than being sent as `null`.